**Is there a rule of thumb for matching credentials to resources in the Anthropic Terraform provider?**

Yes: on the Claude API, sort each resource into one of two groups.

Managed Agents resources, such as agents, environments, vaults and skills, live in a workspace and take a workspace-level credential. That means a federation profile whose rule has `workspace:developer`, a login with the default scopes, or a Developer API key scoped to a workspace.

Organization resources, such as workspaces, workspace members, service accounts and federation rules, take a federation profile whose rule has `org:admin` or a login made with `--scope org:admin`. A workspace-scoped Developer API key is accepted for none of them. An Admin API key covers only part of the organization group and none of the Managed Agents group.